**Two baseline runs in `/eval-builder`**

`/eval-builder` scores for `/code-review` can differ between runs even when nothing has changed. To measure that variation, run the eval twice before making any edit to `REVIEW.md`, the review rules file at your repository root. The scores are recall (how many known bugs were caught) and noise (average comments on a healthy pull request). Each run counts toward your usage. This Claude Code command is in public beta and works with a Claude subscription, not an API key.